An architecture firm keeps building-code notes in one folder and project briefs in another. Its Claude Agent SDK assistant finds them through `cwd` and `add_dirs` (`additionalDirectories` in TypeScript), both set to paths on an office workstation. Porting to Claude Managed Agents (beta), the developer can't find where those paths should go.

They don't carry over. Local paths made sense when the agent ran in a process the firm operated, but Managed Agents runs in Anthropic's infrastructure, and its built-in tools work in the session sandbox. The replacement is to upload or mount files as session resources. For each local note or brief the agent reads, the developer uploads it through the Files API and mounts it on the session under `resources` (`Resources` in C# and Go).